The architecture sketch for a recipe-sharing app shows one Google Cloud project holding two boxes. The workspace named "imports" runs an agent that reads cooking blogs from around the web. The workspace named "publishing" runs an agent that changes the live recipe catalog. The team treats the line between the boxes as a wall.

With Claude Managed Agents (beta) on Claude Models on Google Cloud (Anthropic managed), that line separates nothing as far as access goes. Access is controlled by Google Cloud IAM, and an IAM role covers all workspaces in its project. The role that the low-trust import workload holds therefore applies to "publishing" too.

The fix is to redraw the sketch with two Google Cloud projects, one for each trust level. The import workload gets its role in the first project, and the publishing workload gets its role in the second, together with its vaults.